**Someone told me the Claude Agent SDK is basically the engine of Claude Code offered as a library. True? And why would an investment firm want it?**

That description is accurate. The Claude Agent SDK, short for software development kit, packages the agent loop behind Claude Code as a library. Anthropic's guide "The AI investment firm" presents it as the way a firm's developers build agents of their own, and it names research, risk, reconciliation, and surveillance as areas for them. Agents built this way work with the firm's data and follow the firm's methods.